Marisa chairs the board of a regional homeware chain, and a fellow director has asked why a furniture and kitchen retailer should spend meeting time on artificial intelligence at all. She wants a short account of what is squeezing businesses like theirs.

Anthropic gives one in "The enterprise AI transformation guide for retail." The guide opens with a foreword titled "The AI imperative for retail: what separates leaders from laggards," and its first claim is that retail leaders face intense pressure from three directions. Margins are razor-thin. Amazon and digital-native brands are raising what shoppers expect from the customer experience. Customers are also demanding instant gratification together with personalized service. Marisa can put these three pressures to the board as Anthropic's framing of the problem and ask which of them weighs most heavily on their own stores.